**Q: Why would I run Claude with no Skill at all when the whole goal is building an Agent Skill? Seems like wasted effort.**

Those runs serve two purposes in evaluation-driven development. The first is finding gaps: you give Claude representative tasks without a Skill and document the specific failures or missing context. You then build three scenarios that test those gaps. The second purpose is the baseline, a measurement of Claude's performance without the Skill. After you write minimal instructions, each evaluation run gets compared against that baseline as you refine. So the no-Skill runs tell you both what the Skill has to fix and what its results are measured against.